**Time spent waiting for a slot**

An eval runner that limits concurrency with a semaphore makes some cases wait locally before their Claude API request goes out, and it may process each response after it arrives. Both intervals describe the rig, not the model, so both are left out of the model-latency column. A team that still wants the end-to-end duration can record it in a second column as total wall-clock time.